**I was browsing anthropics/oncall-kit on GitHub and found INC-2039.md, which reads like a Slack incident thread. Is that a real outage someone published?**

No, it's made up. The On-Call Kit repository keeps fictional incident threads as test fixtures under `test-fixtures/corpus/threads/`, and the heading of `INC-2039.md` says so: "FICTIONAL — test fixture".

The thread models a short incident record. Dated 2026-06-14, it opens with alerts-bot reporting `deploy-lag` firing at 14:38. A responder, Priya Shah, acknowledges with "on it." and lists her investigation steps: error rate by release tag, a diff of the release against the previous one, and canary results in the pipeline. She names the root cause ("migration step slow; deploys queued behind it") and the fix ("split migration"). At +31m she confirms that metrics are back to baseline and resolves the incident.